No figure may appear in the chat summary of a report unless the full page prints it too. Detail stays with the page as well: tables, logs, methods and the explanation behind any exception or decision are all left there, so the summary names only the item and its number. These limits come from `shared/replies.md` in the Claude for Manufacturing plugin and apply to the short summary of the morning report, Operations page and supplier bid comparison.